Freeing finance and fund specialists to spend more time on work that requires their judgment was the benefit reported in a Dec 18, 2026 article among Anthropic's Claude enterprise announcements. The agents described there trace information and investigate exceptions, with Claude used to investigate financial differences and help fund administration. The company that created those agents together with Anthropic was Morgan Stanley.